A platform team at a logistics company runs Claude Code on Bedrock. Mei, the tech lead, noticed that her developers always had to launch the review command by hand, and she added a reminder to the pull request checklist so nobody forgot.

The command is `/code-review`, and Claude Code 2.1.246 (August 25, 2026) widened the setups in which Claude can start it on its own. After that release, Claude could also launch `/code-review` itself on Bedrock, Vertex AI and Foundry, through the Claude apps gateway, and when telemetry or non-essential traffic is disabled. Mei's Bedrock setup is on that list, so moving the team to 2.1.246 or later is the step to take. She can confirm each developer's version with `claude --version`.